# Decision guide: local or cloud for riv2025-long-horizon-coding-agent-demo

The autonomous coding agent in anthropics/riv2025-long-horizon-coding-agent-demo, an archived repository built for AWS re:Invent 2025, can run on a developer's machine or in an AWS Bedrock AgentCore container. The choice depends on which parts of the harness, the system that runs the agent, are needed.

**Choose local mode to run the agent against a project without GitHub or AgentCore.** ONBOARDING.md notes that local mode has neither GitHub integration nor AgentCore and runs the Claude SDK directly.

```bash
pip install -r requirements.txt
make launch-local PROJECT_NAME=canopy
# Or run directly
python claude_code.py --project canopy
```

**Choose the cloud deployment when AgentCore invocation or GitHub issue handling matters.** The harness has no HTTP endpoints. It is invoked when `invoke_agent.py` calls `bedrock_agentcore.runtime.invoke_agent()` with a JSON payload, and it finds work because `issue-poller.yml` polls the GitHub API for approved issues every 5 minutes. Its remaining channels are AWS SSM parameters for state and Git commits to the `agent-runtime` branch as output.

**Know which identities the harness uses.** Authentication is AWS IAM throughout: `claude-code-agentcore-role` for the AgentCore container, and OIDC with a dedicated IAM role, configured in the CDK stack, for GitHub Actions. Canopy, the app that the agent generates, has no auth on its API Gateway since it is a demo app.

**Check the tools first.** The guide gives one prerequisite list for development:

- Python 3.12+
- the `gh` CLI, authenticated to GitHub
- Node.js and npm, for CDK and infrastructure
- Docker able to build with `--platform linux/arm64`, or Rosetta on Apple Silicon
- the AWS CLI configured with the `default` profile